Wei wrote a Claude Code plugin named `formatter` with two skills, `format-code` and `lint-fix`, and one command, `format-all`. Checking it from his shell with `claude plugin details formatter`, he sees a skill count that looks too high and no heading for commands, and he suspects a packaging mistake:

```text
Component inventory
  Skills (3)  format-all, format-code, lint-fix
  Agents (1)  style-reviewer
```

Nothing is wrong with the plugin. The component inventory is the list of what Claude Code found in the plugin, and it counts commands together with skills. A command such as `format-all` therefore appears under `Skills`, and two skills plus one command read as `Skills (3)`. The command still gets its own row in the per-component cost table further down the output.